**Q: I'm a front-end person building my first MCP app widget, and neither my external stylesheet nor my web font is loading. Is there one fix for both?**

There are two causes and two fixes, according to the `build-mcp-app` skill in the `mcp-server-dev` plugin. An MCP app widget is HTML rendered in an iframe in chat, under a restrictive Content-Security-Policy. External CSS doesn't load because of the `style-src` restriction, and the fix is to inline your styles in a `<style>` tag. Fonts don't load because of the `font-src` restriction, and the fix is to use system fonts, for example `font: 14px system-ui`.